# Two Sentry credentials in sentry-autofix, compared

Anyone setting up sentry-autofix, the Claude Managed Agents quickstart that fixes Sentry errors with a pull request, authorizes Sentry twice. Two clients are involved, and each holds a credential of its own.

| | Plugin credential | Vault credential |
|---|---|---|
| Used by | Sentry's Agent Plugin for Claude Code, during setup | Sessions that a webhook starts |
| How to obtain it | Run `/mcp` in Claude Code and sign in, if Claude reports the `sentry` server as unauthenticated | `./agents/setup.sh` runs `npm run sentry-login` |
| Who keeps it | Claude Code, which owns the OAuth session and doesn't share it | An Anthropic vault |

The vault login prints a URL, obtains a grant with PKCE, and writes both the access token and the refresh token to the vault. A Sentry token never goes into `.env`, a command-line argument, or the agent prompt.

Two separate limits apply on the vault side. The first concerns the grant. On Sentry's approval screen, only **Inspect Issues & Events** and **Seer** should stay checked. The server offers five scopes, and `sentry-login` asks for three of them: `org:read`, `project:write` and `event:write`. If the returned token reports any scope outside those three, the helper refuses to store it.

The second limit belongs to the agent and is independent of the scopes. It allowlists five Sentry MCP tools:

- `get_sentry_resource`
- `find_organizations`
- `search_issues`
- `search_events`
- `analyze_issue_with_seer`